**Send file content** is an Inference hooks setting (Claude Enterprise only; file checks are in beta). With it off, the file frame for an upload still describes the file and its labels, but `content` says the file wasn't sent:

```json
{
  "type": "file",
  "request_id": "req_def456",
  "tenant_id": "11111111-1111-1111-1111-111111111111",
  "session_id": "22222222-2222-2222-2222-222222222222",
  "actor": {
    "type": "user",
    "id": "user_01AbCdEfGhIjKlMnOpQrStUv",
    "email_address": "alice@example.com",
    "groups": [{ "name": "Finance" }]
  },
  "source": { "application": "claude-ai", "client": "web" },
  "metadata": {},
  "file": {
    "file_name": "q2-report.docx",
    "media_type": "application/vnd.openxmlformats-officedocument.wordprocessingml.document",
    "size_bytes": 48213,
    "sensitivity_labels": {
      "type": "found",
      "labels": [
        {
          "type": "mip",
          "label_id": "33333333-3333-3333-3333-333333333333",
          "entra_tenant_id": "44444444-4444-4444-4444-444444444444"
        }
      ]
    },
    "content": { "type": "not_sent", "reason": "not_enabled" }
  }
}
```